**Seeing other participants versus starting your own camera**

Viewing another participant in a Zoom Video SDK for Windows session requires subscribing to that participant's Canvas or Pipe, the SDK's two rendering paths. Turning on the local camera is a separate action handled by a different kind of object. The Zoom plugin's `video-sdk/windows` skill explains that these objects, the SDK's helpers, act only on the local user's streams. For the local camera, the call goes through the video helper:

```cpp
videoHelper->startVideo();
```